The Claude Developer Console provides built-in observability for Claude Managed Agents. It offers a native visual timeline view of agent sessions (a session is one run of an agent) and a debugging experience for examining any transcript in depth. The console records every event, so a user can scrub the timeline, open any step, and read that step's raw payload. This follows from the way Managed Agents stores a whole run as a record of events.